**I put my servers in `~/.claude/mcp.json`, which seemed like the obvious spot, but Claude Code's `/mcp` shows nothing. Why?**

Claude Code doesn't read that path. The correct MCP (Model Context Protocol) configuration files are `~/.claude.json` and `<project>/.mcp.json`. Servers placed in any of these locations won't appear in `/mcp`:

* `~/.claude/.mcp.json`
* `~/.claude/config/mcp.json`
* `~/.claude/mcp.json`
* `%APPDATA%\Claude\mcp.json`

For servers you want in all your projects, run `claude mcp add --scope user`, which writes to the `mcpServers` key in `~/.claude.json`. For servers shared with a project, edit `.mcp.json` at the project root. On Windows, `~/.claude.json` is `%USERPROFILE%\.claude.json`, and if `CLAUDE_CONFIG_DIR` is set in your shell, the file is `.claude.json` inside that directory.